# Decision guide: can this row go into a total?

Skills in the claude-for-manufacturing plugin read a joined working file governed by the consolidated dataset contract. Each row has a `join_status` (how it joined) and `integrity_flags` (named integrity-check failures). The contract gives a bad condition one of two outcomes: it blocks the figure, or it degrades, meaning the skill carries on with a stated limit.

**1. Is `join_status` `duplicate`?** Any total that includes that key is blocked. Surface both rows.

**2. Does `integrity_flags` hold `mixed_sign`?** Any total of that record type's quantities is blocked. These first two cases are the only ones that block, and the rest degrade.

**3. Is `join_status` `proposed_normalization`?** The row is not joined yet, and no total may treat it as matched. Mark any figure that would use it as provisional, show both spellings, and show the fix awaiting a yes.

**4. Is the row `unmatched`?** Check `mismatch_class`. Class 1 is an orphan and must be named in the output. Class 7 is a date-window mismatch, which is not an orphan.

**5. Is `uom`, the unit of measure, absent?** Report the quantity, decline to aggregate it and give the reason.

**6. Is this a minutes total?** Hold rows flagged `end_before_start` or `duration_mismatch` out of every minutes total and the minutes ranking. They still count as events, and the exclusion is stated with the row.

**7. Does the figure depend on time?** A row whose `as_of` timestamp cannot be resolved to a zone is usable for counting and not for correlating. A `future_timestamp` flag makes `as_of` untrusted, so state no age or "data as of" from it.

**8. Is it an NCR?** With `ncr_part_differs` or `ncr_dated_before_wo`, keep the NCR's part label or date out of same-part history and defect dating, and show both values.